Is request interception available in the Anthropic SDK when the model is `claude-mythos-preview`? It is, and the same applies to `claude-mythos-5`, `claude-mythos-5-1` and `claude-mythos-5-2`. On the Fable side, `claude-fable-5`, `claude-fable-5-1` and `claude-fable-5-2` are covered too. With any of these models, a developer can inspect or replace requests and responses through SDK middleware, which is also known as an interceptor.